**Q: How would I tell whether writing intent.md files is actually working for us?**

A: Anthropic's AI-native SDLC playbook offers one leading indicator and two lagging ones for intent.md, the proto-spec that captures an idea. The leading indicator is the time from the first conversation to a committed intent.md, read from git history. The playbook expects it to fall from a multi-week elicitation and refinement cycle to hours. The first lagging indicator is the survival rate: the share of intent.md files that the product owner accepts into the Design stage rather than closes. The second counts the changes made to an intent.md after the first commit of spec.md, the requirements and design spec, for the same change.